**Turning on edits that clear thinking and tool uses**

Clearing earlier thinking and earlier tool uses from an agent's context is requested on the Claude API with a list of edits and a beta flag. The Claude Cookbook notebook "Cost Optimization on the Claude API" (August 9, 2026) sends both through the beta messages method of Anthropic's Python SDK, where `SONNET` stands for its Sonnet model ID and `messages` for the conversation so far:

```python
CE_EDITS = [{"type": "clear_thinking_20251015"}, {"type": "clear_tool_uses_20250919"}]

r = client.beta.messages.create(
    model=SONNET,
    max_tokens=4096,
    messages=messages,
    betas=["context-management-2025-06-27"],
    context_management={"edits": CE_EDITS},
)
```

This beta feature is called context editing.